**Field names for permissions in Java and PHP**

*Writing an agent in Java, colleague's on PHP. The Python samples say `default_config` and `mcp_server_name`. Same spelling for us?*

No, both of your SDKs use camelCase for these Claude Managed Agents (beta) fields, and Java and PHP spell them identically:

| Python | Java and PHP |
| --- | --- |
| `default_config.permission_policy` | `defaultConfig.permissionPolicy` |
| `mcp_server_name` | `mcpServerName` |
| `mcp_servers` | `mcpServers` |

The meanings carry over unchanged. `defaultConfig.permissionPolicy` sets the permission policy for a toolset's tools, `mcpServers` lists the agent's MCP servers, and `mcpServerName` on the `mcp_toolset` entry must match the `name` of a server in `mcpServers`.